**Do stored documents add to pay-as-you-go charges in Claude?**

Every token Claude processes is chargeable once a paid plan (Pro, Max, or Ultra) is past its included limits and running on purchased credits. That covers more than the messages a person types. When a conversation uses a document kept in a project's files, the document occupies context, and its tokens are among those processed. Usage credits, the name of this pay-as-you-go balance, therefore apply to project content too.